List API Keys, an Admin API operation on Claude Platform, began reporting expiration information with the key expiration release of July 8, 2026. Each key's expiration appears in the `expires_at` field of the response. The expiration itself is chosen when the key is created in the Claude Console, as a preset, a custom duration, or **Never**. Keys that existed before the release were not affected by the feature.